**Q: Setting up Claude Code in a CI pipeline. Nobody's around to click approve, and I want to decide up front what it may do. Which mode?**

Use `dontAsk`. This permission mode is meant for CI pipelines and restricted environments where you pre-define what Claude may do. Tool calls that would otherwise prompt are auto-denied, though a mod you installed can still approve some of them, and most calls that your `permissions.allow` rules approve go through.

Start it with the `--permission-mode` flag:

```bash
claude --permission-mode dontAsk
```

While the mode is active, the status bar shows `⏵⏵ don't ask on`.